**Q: We'd rather our MCP server carry our company's domain than a GitHub handle. I assumed the name would be something like `example.com/my-server`. Is that right?**

Close, but the domain is written backwards. When you use domain-based authentication with the official MCP Registry (currently in preview), the server's name in `server.json` must have the form `com.example.*/*`. Here `com.example` stands for the reverse-DNS form of your domain name, meaning its labels in reverse order, so `example.com` becomes `com.example`.

A name that follows the pattern:

```text
io.modelcontextprotocol/everything
```

The prefix `io.modelcontextprotocol` is the reversed domain and `everything` is the server's own name. Names beginning with `io.github.username` or `io.github.orgname` are the format for GitHub-based authentication instead.